A platform engineer at a logistics company is asked whether Anthropic has published anything ready-made for standing up its gateway in the company's Amazon cloud account, and whether she can ship it unchanged. The place to look is the `examples/gateway/aws` directory of the anthropics/claude-code repository on GitHub. It holds reference deployment artifacts for running Claude apps gateway on AWS, with Amazon Bedrock as the upstream. The README for that directory is explicit about their status: the files are "provided as a working example rather than a supported production deployment." It tells readers to adapt them to their own environment. So she can study and borrow from `setup.sh`, the `Dockerfile`, `gateway.yaml.example` and `terraform/`, but she should expect to change them before relying on them.